Who looks at the findings of automated safety monitoring depends on one setting. With it off, as the Enterprise Frontier Safeguards beta demands, a finding can reach your own team as a Safety Case. With it on, a small and specialized group of Anthropic staff can examine those findings, an arrangement you can keep solely for workspaces on Anthropic-managed storage. The setting is called Anthropic Human Review.